**Getting an SSH host from your own command in Claude Desktop**

A Code session in Claude Desktop can connect over SSH to a host that your own command supplies. Version 3.6556.1 introduced this on 2026-10-22 for the macOS and Linux apps, and third-party deployments were excluded. Setup has two steps. First, put an entry under `sshHostCommands` in your Claude Code settings, giving it an `id`, a `name` and a `command`. Second, open the environment menu and pick "Create" with the entry's name.